**Confirming that your thinking history arrived intact**

After a multi-turn call to `claude-sonnet-5-5`, you may want evidence that none of the earlier thinking blocks were discarded and that no invalid block slipped through to the model. The Claude API can supply that evidence if you add `thinking-binding-controls-2026-08-01` to the `anthropic-beta` header and call a model that supports thinking. The response then has one more field alongside `usage`, and an empty value there means nothing was dropped and nothing invalid was let through. That field is `input_transformations`.